The cloud-onboarding skill, part of the Elastic plugin for Claude, onboards an Elastic Cloud organization. It configures the Cloud context and API key of the `elastic` CLI, the command-line tool, and establishes a default region. After that setup it invites users and assigns them Serverless project roles, which can be either predefined roles or custom ones.